**Worked example: reading the Zoom AI Companion endpoint table**

Suppose a developer wants to fetch a user's AI Companion conversation archives from Zoom and opens `ai-companion.md`, a reference in the rest-api skill of the Zoom plugin for Claude (Anthropic's knowledge-work-plugins repository). The endpoint table there has a single row:

| Method | Endpoint | Summary | Operation ID |
|---|---|---|---|
| GET | `/aic/users/{userId}/conversation_archive` | Get AI Companion conversation archives | `GetAICconversationarchives` |

There are no alternatives to weigh. By the reference's count, the Zoom AI Companion API has one endpoint operation, one path template and one tag. A tag is a label for grouping operations, and here it is named Archive, with this row filed beneath it.

Each column answers a practical question. The method is GET. The endpoint is a path template, meaning that `{userId}` is a placeholder to be replaced with a real value. The summary confirms that the operation does what the developer wants, and the operation ID, `GetAICconversationarchives`, is the operation's identifying name.

A path alone is not a full address, so the developer also needs the base URL, which the reference gives as `https://api.zoom.us/v2`. Joining the base URL and the path produces the request line:

```
GET https://api.zoom.us/v2/aic/users/{userId}/conversation_archive
```